Hana, a freelance translator, likes the idea of billing clients by typing a request to an assistant. Her worry is a wrong amount reaching a client before she has seen it.

The marketplace listing for the Intuit QuickBooks plugin for Claude speaks to that concern. It says the plugin can "Create and send invoices, estimates and payment links, and record bills, expenses and payments, always with a preview and your confirmation first." The preview and confirmation apply to both groups of actions: the things sent out and the things entered in QuickBooks Online. If Hana asks in Claude for an invoice for a finished translation, the listing's description means she sees a preview and must confirm before it is sent. Recording an expense, such as a dictionary subscription, follows the same order.